**`CLAUDE_CODE_PROVIDER_MANAGED_BY_HOST` sessions and ignored variables**

`CLAUDE_CODE_PROVIDER_MANAGED_BY_HOST` sessions in Claude Code were changed in version 2.1.300 (October 14, 2026) to ignore four kinds of variable when they appear in settings: CA-bundle, tool-proxy, git TLS and git config variables. `SSL_CERT_FILE` is one example. Claude Desktop is the exception to the full rule, since under Claude Desktop these variables are ignored only in project settings.